**Is there a ready-made crop tool definition I can start from?**

*I want Claude Fable 5.1 to zoom in on parts of busy charts, and I'd rather not design the tool from scratch.*

Yes, the Claude cookbook has one. Its crop tool recipe, at https://platform.claude.com/cookbook/multimodal-crop-tool, includes a working definition of an image-cropping tool. This kind of tool hands the model a chosen region of an image, cropped and enlarged, so that Claude Fable 5.1 can inspect details more closely. A cropping tool helps on its own, which makes the recipe a useful starting point when running a container with image-processing libraries would be too much overhead.